"Post SMS message" is a Zoom Phone endpoint that the Zoom plugin's granular scopes reference (`granular-scopes.md` in anthropics/knowledge-work-plugins) pairs with a read scope. The OAuth scopes given are `phone:read:sms_message` and `phone:read:sms_message:admin`, and no `:master` variant is listed for this endpoint. "Get SMS by message ID" uses the same `phone:read:sms_message` scope, unsuffixed and as `:admin`, and additionally lists `phone:read:sms_message:master`.